**Q: I spotted something called Playwright in the Claude marketplace. Am I right that it's a Microsoft tool for letting Claude drive a browser?**

Yes. Playwright is a plugin listed in the Claude marketplace at claude.com/marketplace/plugins/playwright, and the listing describes it as a browser automation and end-to-end testing MCP server by Microsoft. The server supplies the browser automation tools that Claude uses to carry out tasks on the web. With the plugin, Claude can interact with web pages, take screenshots, fill forms and click elements. Testing is the other half of its purpose: Claude can also run automated browser testing workflows through it.